`$event->content` on an `agent.message` event is the array of content blocks that make up the agent's reply in a Claude Managed Agents session (PHP SDK, beta namespace). Every block has a `type`. Blocks whose type is `'text'` hold the agent's words in `$block->text`, so an event loop walks the array, checks the type and prints only those. Here `$stream` is the result of `$client->beta->sessions->events->streamStream()`:

```php
foreach ($stream as $event) {
    match ($event->type) {
        'agent.message' => array_walk(
            $event->content,
            static fn($block) => $block->type === 'text' ? print($block->text) : null,
        ),
        default => null,
    };
}
```